# Study cards: refusals, switch-offs and exclusions in Claude API data arrangements

These cards use three terms. Legacy ZDR is legacy zero data retention, EFS ZDR is the beta Enterprise Frontier Safeguards arrangement, and HIPAA readiness is the arrangement that governs protected health information (PHI). Ratings refer to the Messages API and related endpoints.

**Card 1. Which beta header draws a 400 error for a HIPAA-enabled organization?**
`thinking-display-titles-2026-12-01`. It belongs to thinking titles (`display: "titles"` in `/v1/messages`), a feature that is ZDR eligible but not HIPAA eligible.

**Card 2. Under what conditions might the Batch API refuse a new batch?**
For some organizations, `/v1/messages/batches` refuses new batches under EFS ZDR or when Anthropic Human Review is off. Batch processing is eligible for neither ZDR nor HIPAA readiness.

**Card 3. What turns off structured outputs with Claude Fable and Claude Mythos models?**
A customer-managed key under EFS ZDR does.

**Card 4. Why are structured outputs "Yes (qualified)" for ZDR?**
The JSON schema is cached for up to 24 hours since its last use, while prompts and outputs are not stored. Strict tool use (`strict: true` on tools) runs through the same grammar pipeline and gets the same treatment. The feature is HIPAA eligible, but PHI must not appear in schema definitions.

**Card 5. Is either MCP feature eligible for anything?**
No. The MCP connector (`/v1/messages` with `mcp_servers`) retains data according to standard policy. MCP tunnels (`/v1/tunnels`) is a research preview, and the Security model section of its documentation page describes its data-flow boundary and subprocessors. Both are ineligible for Legacy ZDR, EFS ZDR and HIPAA readiness.

**Card 6. Will the API always reject an ineligible feature?**
No. The 400 error in Card 1 is a specific case, and in general you should not rely on the API to block such features.